**Guided or manual: two ways to set up the Linear × Claude Managed Agents quickstart**

The project in `managed-agents/linear` of anthropics/claude-quickstarts connects Linear issues to a Claude Managed Agent, an agent that Anthropic runs. Its README offers two setup routes, and both end with `bun run dev`.

The guided route hands the sequencing to Claude:

```bash
cd managed-agents/linear
bun install
claude "walk me through setting this up"
```

Claude reads `skill.md` and takes the user through the Linear OAuth app, the agent and webhook, the env vars and `bun run dev`, in the order that works.

The manual route leaves each step to the user:

```bash
ant auth login                  # or export ANTHROPIC_API_KEY
ant apply agents environments
cp .env.example .env
bun run dev
```

After copying `.env.example`, the user follows the local dev checklist in `skill.md` for the Linear and webhook halves before starting the server.

| | Guided | Manual |
|---|---|---|
| Who drives | Claude | The user |
| Use of `skill.md` | Claude reads it | The user follows its local dev checklist |
| Last step | `bun run dev` | `bun run dev` |

Both routes depend on `skill.md`. Besides the setup checklist, it holds the mental model, the gotchas and the debugging notes. It also has a part called "Issue text is untrusted input", about what a mention can make the agent do, which the README cites under "Before you expose it".